Three unrelated fixes and one long migration are waiting for Amara, the only engineer at a small nonprofit. She uses Claude Code daily, one task at a time, and wants to know how to get several jobs moving at once and which approach suits which job.

Anthropic's "Claude Code: Advanced" workshop has a topic for this called "Agent orchestration." It covers four techniques: subagents, custom agents, parallel sessions with git worktrees, and loops for long-running work. The topic also includes "the judgment for when to reach for which," which is the second half of Amara's question.

Anthropic names agent orchestration as one of two things that separate casual users from power users, and the workshop teaches it during a 90-minute hands-on session.